Reusing a prompt prefix on the Claude API does not involve storing the prompts or Claude's outputs. What stays in memory are KV cache representations and cryptographic hashes, kept for the cache lifetime (TTL) and removed promptly after expiry. The feature that handles data this way, prompt caching, is eligible for zero data retention (ZDR), though Covered Models are subject to restrictions.